**Q: I'm new to Claude Code and rely on a screen reader. In a long conversation, how do I tell what I wrote from what Claude wrote, or find where it ran a command?**

Turn on screen reader mode, for example with `claude --ax-screen-reader`. In that mode, every message in the transcript begins with a label that your screen reader announces:

- `you:` marks your own messages.
- `claude:` marks Claude's replies.
- `thinking:` marks Claude's thinking.
- `tool:` marks tool activity, such as a file edit or a command run.

These labels are also searchable. Searching your terminal's scrollback for `tool:` takes you to the places where Claude edited a file or ran a command, and searching for `you:` moves between the messages you sent.